**Rate limited while scripting the MCP Inspector CLI**

*How do I detect a 429, and how long do I wait?*

Check for exit code `11`, which the MCP Inspector CLI uses when the server answers HTTP 429. The JSON error line on stderr has `code` set to `rate_limited` and also carries `method`.

For the wait, the envelope offers two more fields. `retryAfter` holds the `Retry-After` header as the server sent it, and `retryAfterMs` is present when the server sent one that parses. A server may send no usable header, so have your script fall back to its own delay when `retryAfterMs` is missing.